The IAM requirements for bearer tokens (Amazon Bedrock API keys) in Claude in Amazon Bedrock are the same for both token types. The identity whose permissions the token carries needs both of these:

```
bedrock-mantle:CallWithBearerToken
bedrock-mantle:CreateInference
```

For a short-term token, that identity is the IAM identity that generated it. For a long-term token, it is the IAM user that the token belongs to.